**We set up workload identity federation variables for Claude, but the SDK seems to ignore them. What's the lookup order?**

When no credential is passed in code, the C# v13 client, the Go v2 client and Java v3's `fromEnv()` use the first match in this list:

1. `ANTHROPIC_API_KEY`
2. `ANTHROPIC_AUTH_TOKEN`
3. `ANTHROPIC_PROFILE`
4. The workload identity federation variables
5. The active profile on disk

Federation is fourth, so a key, token or `ANTHROPIC_PROFILE` in the environment wins over it, while the active profile on disk does not. Look for one of the first three and unset it. Also check your code, since a credential passed there bypasses the list entirely. In Go, this order is unchanged from v1.